**Q: Who acts as the identity provider for Claude sign-in, which grant does it use, and how many clients do I register?**

Anthropic is the OpenID provider. Sign in with Claude, a beta feature, runs on Claude Platform OAuth, and every sign-in is an OpenID Connect (OIDC) authorization code flow with Proof Key for Code Exchange (PKCE). As for clients, one is enough: you register your product as a single OAuth app, which gets a client ID, and both your connector in Claude and your product use that app. A team with a website and a connector therefore makes one registration. Endpoints and parameters can change during the beta.